A language-flashcard app has generated example sentences through the Messages API for some time, with the serving location set beside the model name in each request. Porting the feature to Claude Managed Agents, the developer notices that agent fields are flat (`name`, `model` and `system` are all top-level) and plans to paste the location setting in alongside them.

That setting, `inference_geo`, changes position between the two products. On the Messages API it is a top-level request parameter. In Managed Agents it is always nested inside `model` and is never top-level, so `model` has to be an object instead of a bare ID string:

```json
{
  "name": "Sentence writer",
  "system": "Write short example sentences for flashcards.",
  "model": {"id": "claude-opus-5-6", "inference_geo": "us"}
}
```

The value is `"us"` or `"global"`. A model without support for geographic inference pinning returns a 400.